Amara pasted a prompt into claude.ai asking Claude to nudge her every weekday morning about her coursework. The chat is closed now, and she isn't sure anything was actually created. She would rather not wait until tomorrow to find out.

The first lesson of AI Fluency for Scientists, a beta course on Claude Academy, includes a step for checking this. To confirm that a reminder is set, the learner finds the first reminder either in their calendar or under Scheduled in Claude's sidebar. Because Amara asked Claude for a scheduled task, she can look under Scheduled in the sidebar. Once she sees the first reminder, she knows it will bring her back, and a missed day just means resuming where she stopped.